A consortium analyst has received a very large new collection of cells to add to an established atlas and wonders whether building on the old model is still the best route.

For a large query, meaning the new dataset, the scArches guide in the scvi-tools skill of Anthropic's bio-research plugin suggests Option B: retrain a new scVI model on reference and query together. The guide states the trade-off: this "doesn't preserve reference exactly but may give better results". It works on `adata_combined`, the merged object with a `counts` layer and a `dataset` column reading "reference" or "query":

```python
scvi.model.SCVI.setup_anndata(
    adata_combined,
    layer="counts",
    batch_key="dataset"
)
new_model = scvi.model.SCVI(adata_combined, n_latent=30)
new_model.train(max_epochs=200)
```

Option A, which uses `load_query_data`, remains the one that the guide labels recommended.